An advisor preparing for a client review should be asked only for what no connected system can supply. Questions that come before the prep document is written are therefore limited to facts held by the advisor alone, and none of them may be a request for permission to collect data. Anthropic wrote this rule into the `/pre-meeting` skill, one of the workflows for Claude Cowork in its Claude for Financial Advisors plugin.